The `docket-watcher` agent, a Claude Managed Agent template in Anthropic's anthropics/claude-for-legal repository, attaches two fields to every deadline it computes: `confidence` and `needs_verification`. Its report segregates low-confidence entries and stamps a verification callout on anything not derived from an unambiguous federal rule. The README tells teams to treat these markings as the minimum, not the ceiling, of human review.